Semgrep's first AI breakthrough, as Staff Engineer Bence Nagy described it in Anthropic's case study, was a test about passwords. The company checked whether an AI model could tell actual leaked passwords in code apart from harmless placeholders such as this one:

```
password=REPLACE_PASSWORD_HERE
```

Traditional security tools blindly flag both kinds as vulnerabilities. Semgrep found that AI could accurately determine which alerts were genuine risks and which were false alarms, and that success prompted it to explore how AI could transform its entire security platform.